**Two of my self-hosted Claude Managed Agents sessions share a memory store. If both touch the same file, I'd expect the later `edit` to error out or get merged. What happens?**

Neither. Conflicts are settled in favor of the memory store. Suppose your agent changes a file, and that file has also changed remotely since the worker's last sync. At the next sync, the `EnvironmentWorker` (the SDK worker in your sandbox) keeps the store's version, writes it over the local file, and logs a warning.

From the agent's side, the `write` or `edit` call succeeds and no error arrives afterward. Look in the worker's log to spot these conflicts. To recover, the agent can read the file again and re-apply its change to the store's version.